**Q: Numbers, please. What results did law firms get on Eve Legal?**

Anthropic's case study on Eve Legal, the Claude-powered platform for plaintiff-side law firms, reported these outcomes. Firms on Eve settled cases up to 60 days faster, and case life cycles ran 50% faster. Settlement values increased by up to 30%. Firms took on up to 30 additional cases per lawyer per year across personal injury, immigration, and labor and employment. The platform itself processed more than 12.5 million documents a month. The settlement-time, settlement-value and caseload figures are given as "up to" amounts.